**Our Claude Enterprise org has never touched the web search setting. Is something about to change for us?**

Most likely, yes. Anthropic announced in the Claude changelog on December 16, 2026 that web search would turn on by default on January 15, 2027 for existing Enterprise organizations that haven't saved a setting for it. Web search is the feature that lets Claude search the web and read linked pages. An organization that has never saved a choice for it is the case this change covers. Anthropic named exceptions: organizations with HIPAA or CMEK, and those on K-12 programs, aren't affected. An organization that wants web search to stay off selects Keep disabled in Organization settings > Capabilities before January 15, 2027.